A service written in Rust that wants Claude to use a hosted Model Context Protocol (MCP) server's tools does so through the request itself. The Anthropic Rust SDK offers no client-side MCP helpers for converting MCP types. The beta MCP connector in the Messages API connects to the remote server with no separate MCP client, using request fields like these:

```json
{
  "mcp_servers": [
    {
      "type": "url",
      "url": "https://mcp.example1.com/sse",
      "name": "mcp-server-1",
      "authorization_token": "TOKEN1"
    }
  ],
  "tools": [{"type": "mcp_toolset", "mcp_server_name": "mcp-server-1"}]
}
```

The parameter to set is `mcp_servers`.